**The ELA student page layout in `k12-lesson-plan-creation`**

The ELA student page layout in Anthropic's `k12-lesson-plan-creation` skill is a starting point that Claude is told to adapt whenever a student page is emitted:

```
sections:
  "Before you read"        from_shared:anchor_task ; answer_box if a written prediction
  "Text"                   from_shared:passage   (omit when the text isn't reproduced)
  "Read and respond"       for each question k:
                             group[ {type: from_shared, key: qk, label: "k"},
                                    answer_box ]
                           page_break
  "<exit heading, kid-facing>"     group[ from_shared:exit_ticket, answer_box ]
```

Three headed parts come first: the opening task, the passage and the numbered questions, each question grouped with its own `answer_box`. A `page_break` then separates them from the exit ticket, which sits under a kid-facing heading.